A field meant for an email address is only a `string` as far as PHP's type system goes. When the Claude PHP SDK builds a JSON schema for structured outputs, a plain `string` property maps to `"string"`. Stating that the text must be an email address takes an attribute argument, which travels in the schema and is enforced by the Claude API:

```php
class Subscriber implements StructuredOutputModel
{
    use StructuredOutputModelTrait;

    #[Constrained(format: 'email')]
    public string $contact;
}
```

That argument is `format`, passed to `#[Constrained]` with the value `'email'`.